Porting file-mounting code for Claude Managed Agents (beta) between SDK languages means adjusting the casing of the field that chooses a file's sandbox location. In C# or Go the capitalized `MountPath` is correct, and in Java or PHP it is the camel-case `mountPath`. Outside those four SDKs the field is written in snake case as `mount_path`, as in this Python resource entry:

```python
{"type": "file", "file_id": "file_abc123", "mount_path": "/data.csv"}
```